A Go or C# developer creating an Enterprise Frontier Safeguards workspace for one customer on Claude Platform won't type the Admin API's snake_case names. Those two SDKs capitalize each word, drop the underscores and write ID in capitals. So `user_profile_id` becomes `UserProfileID`, and `external_key_id`, used only when a customer key was registered, becomes `ExternalKeyID`. The two bucket fields, `safeguards_storage` and `transcripts_storage`, turn into `SafeguardsStorage` and `TranscriptsStorage`.